One afternoon a year, a beekeeping supply shop needs its catalog assistant to run with a different set of abilities. Its developer, Agnieszka, planned to skip defining the assistant and describe everything at the start of each run.

Claude Managed Agents (beta, `managed-agents-2026-04-01`) requires the opposite order. A session needs an agent that already exists, and `model`, `system` and `tools` are top-level fields on `POST /v1/agents`. She creates the agent first, then points each session at it in the raw HTTP body of `POST /v1/sessions`:

```json
{
  "agent": { "type": "agent", "id": "agent_abc123", "version": 1 },
  "environment_id": "env_abc123",
  "async_tools": { "type": "enabled" }
}
```

For the yearly exception, the session can use the `agent_with_overrides` form of its `agent` field to override the tools. That override applies to that one session only, so it suits a one-off run, and her ordinary sessions keep using the tools defined on the agent.